"Write a good summary" is a risky instruction to score in an eval of a Claude API application. One qualified reviewer may pass a given output while another fails it, so the resulting number says as much about the grader's taste as about what the model can do. The fix is criteria on which two domain experts, working independently and looking at the same output, would agree. An eval audit checks for this under the name unambiguous success criteria.